**Inherited a Bedrock streaming loop with a branch that skips `amazon-bedrock-invocationMetrics`. Dead code now?**

Yes, on the `anthropic` Python SDK 1.x you can delete it. When streaming from Bedrock, 1.x skips event types that the SDK doesn't know instead of yielding them to your loop, and the `amazon-bedrock-invocationMetrics` frame is the only known case. A branch that filters it out has nothing left to match. Before removing it, read what the branch really does. If it records or forwards the invocation metrics rather than discarding them, the upgrade has cost you something, because that code no longer receives the metrics on 1.x. Treat that as a decision for your team, and open an issue with the SDK, which asks users of those metrics to do so.